**Shortest Python code that gets Claude Opus 5.6 operating my desktop end to end, with an approval prompt that names the tool?**

Open your computer toolset driver in a `with` block, list the instance in `tools`, and iterate over the tool runner, which runs the agentic loop. The computer toolset is in beta in the Claude Python SDK. `MyDesktop` is your `BetaAbstractComputerToolset20260801` subclass, `display` is your desktop wrapper, and `ask_user()` is your function that asks a person:

```python
from anthropic import Anthropic

client = Anthropic()
with MyDesktop(
    display,
    confirm=lambda context: ask_user(f'Allow the "{context.member}" tool?'),
) as desktop:
    runner = client.beta.messages.tool_runner(
        model="claude-opus-5-6",
        max_tokens=1024,
        tools=[desktop],
        messages=[{"role": "user", "content": "Open the text editor and type hello."}],
    )
    for message in runner:
        print(message)
```

The tool's name reaches `confirm` as `context.member`. Passing `confirm` is required while `type` or `key` is enabled.